StriveTogether and Start Early both commented on the nonprofit skills in Claude on the Claude for Nonprofits page. StriveTogether said the skills help it find funding opportunities, connect a funder's goals to its programmatic work, and pull relationship history from its CRM. Start Early said Claude first saved staff time on tasks like formatting, and that the skills offer a vision of AI supporting whole workflows instead of single tasks.